**I turned on server-side fallback and still got a refusal. Is it broken?**

*I'm new to the Claude API. I added `fallbacks` and the `server-side-fallback-2026-07-01` beta, and I assumed some model would always answer.*

A fallback is another attempt, and that attempt can be refused as well. Server-side fallback, a beta feature, has the API retry a refused request on a different model. To learn why a refusal came back anyway, inspect two parts of the response: `stop_details` and `usage.iterations`, which lists each model that ran, in order.

Look first for a `fallback_message` entry, because it points to the most likely cause: a fallback model did run, and it also declined. In that case the fix is to rephrase the request.